**My agent loop restates the project rules after the tool results on every step so the model stays on track. Harmless, right?**

It can backfire on Claude Sonnet 5.5. Instructions or context added after the tool results on every step put text right behind those results, possibly on each tool call. The model is trained to resist malicious instructions that arrive through tool results, and this pattern can lead it to treat a real user message as a possible prompt injection. Letting users send messages partway through a multistep turn can trigger the same misread, because their text also lands right after tool results.

Frequency matters. An occasional one-turn reminder arrives far less often than per-step text. If Claude Sonnet 5.5 still reacts to a reminder this way, send it less often.